SEP-2567 (created 2026-03-11) removes per-session and per-connection scope from Model Context Protocol (MCP) list endpoints such as `tools/list`, yet it still allows results to vary by the authorization presented on the request. A server can return different tool sets to different principals or scopes. Credentials are carried on each request, so this variation relies on per-request input and not on connection state, which keeps it within the proposal's constraint.